**Brandfetch plugin tools**

The Brandfetch plugin for Claude, which pulls a brand's logos, colors, fonts, and voice into a conversation, provides six tools. Its Claude marketplace listing gives their names as follows:

- `brand_search`
- `build_logo_urls`
- `enrich_transaction`
- `get_asset_base64`
- `get_brand`
- `get_brand_context`

Three of the six names begin with `get_`, and the listing presents all of them in alphabetical order.